A trainee in the quoting office has a request for prices at 100, 500 and 1,000 pieces. Her spreadsheet has one quantity column, and she considers entering 533, the average.

The `customer-inquiry-intake` skill in Anthropic's Claude for Manufacturing plugin tells Claude never to average a range or a set of price breaks, which are the separate quantities a customer wants priced. Setup cost amortizes across quantity, meaning it is spread over the pieces made. The skill gives that as the entire reason unit price drops with volume and the reason quantity breaks exist at all. Averaging 100, 500 and 1,000 into 533 destroys the thing that `quote-build`, the plugin's downstream quoting skill, is for. The three quantities are instead captured as three entries, each with its unit of measure.